**My alert for removed Linked billing testers matches only `user_profile_billing_not_authorized`. Is that enough?**

It can miss cases. Removing a test user from a Linked billing app (beta, Claude API) ends each connection to the app that the person approved. New requests that bill those organizations are refused with `user_profile_billing_not_authorized`, typically starting within about 10 seconds. However, a request that carries the access token of one of the ended connections can get `401 authentication_error` instead. Either error can follow the same removal, so have the alert account for both. If a 401 shows up shortly after someone edited the **Test users** list, check whether the token belongs to a connection that just ended.